**An open connector request doesn't keep its place**

*Q: My understanding is that a submitted connector request just waits while Anthropic looks at changes to my OAuth app, then picks up where it left off. Correct?*

No. When a change to the OAuth app starts a review of that app, any open connector review request is canceled, not paused. The app here is the one that your live server uses for sign-up from your connector, the beta feature in which Claude offers **Continue with Claude** to people adding your connector. The connectors in the canceled request return to **Test link only** or **Not approved** in the Claude Console. To get them reviewed, submit a new request after the app's review ends.